A factory maintenance product ships in two builds: a cloud edition on Java 21 and an on-site edition on Java 17. In both, Claude classifies a technician's fault report asynchronously, and the follow-up callback waits on a parts database.

Callbacks that block need their own completion executor, which is where an Anthropic Java SDK client runs callbacks chained onto a pending call. The `completionExecutor` builder method, available in the latest version of the Java SDK, sets it, and the right argument depends on the runtime.

Virtual threads require Java 21 or later, so the cloud edition can use them:

```java
AnthropicClientAsync client = AnthropicOkHttpClientAsync.builder()
    .fromEnv()
    .completionExecutor(Executors.newVirtualThreadPerTaskExecutor())
    .build();
```

The on-site edition passes a cached pool:

```java
AnthropicClientAsync client = AnthropicOkHttpClientAsync.builder()
    .fromEnv()
    .completionExecutor(Executors.newCachedThreadPool())
    .build();
```

Both need `import java.util.concurrent.Executors;`. Each is an `ExecutorService`, which shuts down when the client closes, so it should serve this client alone.